Segment planning is the first step of the QuickDesign skill's UGC video pipeline, and it begins by counting the words in the script. Each Seedance 2.0 segment lasts an integer number of seconds from 4 to 15 and fits about 30 words at a natural pace of 2 words per second. The agent divides the script at sentence or beat boundaries so each segment lands tight, with no padding. The final segment may be shorter, for example 8s for a punchy CTA (call to action).